Registering the issuer is the part of workload authorization grant (WAG) setup that happens outside Anthropic. The issuer is the URL, returned with a `wag` credential, that identifies your organization. Enter the full URL with the MCP server's authorization server and give your agents access there. The location differs from server to server, so search the server's documentation or admin settings for how to accept workload authorization grants. WAG is a by-request Claude Managed Agents beta on the Claude API.